**Our app opens our web login page, which offers Sign in with Claude. After login, can the page hand the app a session token through whatever return URL the app passes in?**

No on both counts. In this arrangement your page must act as the app's OAuth server, as RFC 8252 describes. With Sign in with Claude (beta), that limits what it passes and how:

- It passes only a single-use code.
- It passes the code only by redirecting to a registered URI that the app receives on the device.
- It matches that URI exactly. A local URI's port is the one exception.

If an HTTPS URI opens in a browser instead of the app, its server discards the code and redirects to an error page.